**Telling finished, background and cloud subagent results apart**

A subagent started through the Python Agent SDK may have finished its work, been left running in the background, or been sent by Claude Code to a cloud session. Each case returns a differently shaped dictionary, so an application has to identify the variant before reading other keys. The key to check is `status` in the `Agent` tool's output: `"completed"`, `"async_launched"` or `"remote_launched"`, respectively. To follow cloud work, use the link in `sessionUrl` and the identifier in `taskId`.

```python
{
    "status": "remote_launched",
    "taskId": str,
    "sessionUrl": str,
    "description": str,
    "prompt": str,
    "outputFile": str,
}
```